**Configuring a proxy and CA file for a Linux SSH host in Claude Desktop**

Some Linux remote machines need a proxy, a CA certificate, or both, and a Claude Desktop SSH session there can fail with an API connection or certificate message. Open `~/.claude/settings.json` on the remote machine, leave its current keys in place, and add your values under `env`. This sample uses a proxy at `http://proxy.example.com:8080` and a certificate file at `/etc/ssl/certs/example-ca.pem`:

```json
{
  "env": {
    "HTTPS_PROXY": "http://proxy.example.com:8080",
    "NODE_EXTRA_CA_CERTS": "/etc/ssl/certs/example-ca.pem"
  }
}
```

The proxy URL belongs in `HTTPS_PROXY`, and the certificate file's path in `NODE_EXTRA_CA_CERTS`.